**I think the signing secret for one of our organization webhook endpoints leaked. How do I swap it for a new one through the Claude API, and is there a grace period?**

Send a `POST` to `/v1/organizations/webhooks/{webhook_endpoint_id}/regenerate_signing_secret`, putting the endpoint's ID in the path. This Claude API call, named Regenerate Organization Webhook Endpoint Signing Secret, replaces the secret that deliveries to that endpoint are signed with. There is no overlap window: the old secret stops working immediately. Plan to update whatever relies on the secret as soon as the response arrives, because that response is the only place the new value appears. Organization webhook endpoints are in beta, so the request needs the header `anthropic-beta: webhooks-2026-10-07`.